**Q: Four stakeholder groups in the Claude Cookbook parallel example. Does that mean four worker threads?**

It means three. The stakeholder example in the Python notebook "Basic workflows" (December 19, 2024) calls `parallel()` with only a prompt and the input list, so the `n_workers` parameter keeps its default of 3:

```python
def parallel(prompt: str, inputs: list[str], n_workers: int = 3) -> list[str]:
    """Process multiple inputs concurrently with the same prompt."""
    with ThreadPoolExecutor(max_workers=n_workers) as executor:
        futures = [executor.submit(llm_call, f"{prompt}\nInput: {x}") for x in inputs]
        return [f.result() for f in futures]
```

`n_workers` becomes `max_workers` on the `ThreadPoolExecutor`, and `llm_call` is the notebook's helper for an LLM call. The worker count is not tied to the length of the list, so the four inputs share a pool of three workers. This is sample code, not production code.